Sofia's data analysis agent uses several server tools on the Claude API. One of them, which is neither search nor fetch, produces output containing web addresses. She opened the server tool setting as wide as it goes and expected those addresses to become openable.

The rule she missed belongs to the web fetch tool `web_fetch_20250910` in the beta Messages endpoint. Its `url_sources` parameter controls which sources contribute URLs the tool may fetch. Within it, `server_tool_results` selects which server tools' results contribute, but only `web_search` and `web_fetch` results ever do.

```json
{
  "type": "web_fetch_20250910",
  "name": "web_fetch",
  "url_sources": {
    "server_tool_results": {"type": "all"}
  }
}
```

Even with `"all"`, results from Sofia's other server tool add no fetchable URLs. The setting is useful for choosing between the two that count, for example an `only` filter naming `web_search`.